An IT administrator at a furniture wholesaler is preparing a short briefing for staff who have started using Claude. One warehouse manager has already complained that Claude gave him a confidently wrong answer, and the administrator needs an honest explanation of why that happens.

The accurate explanation concerns hallucination, the term for Claude occasionally producing incorrect or misleading information. Anthropic describes hallucination as a byproduct of some of the current limitations of frontier Generative AI models, and Claude is one of those models. Two examples suit the briefing: in some subject areas Claude might not have been trained on the most up-to-date information, and Claude can display convincing quotes that are not grounded in fact. The briefing should tell staff not to rely on Claude as a singular source of truth and to scrutinize carefully any high-stakes advice it gives.